**Where a product-legal launch memo gets its format and header**

A launch review memo is meant to come out in the team's house format and to open with a work-product header suited to the user's role. Both come from one config file, `~/.claude/plugins/config/claude-for-legal/product-legal/CLAUDE.md`. The role is found under `## Who's using this`, the header under `## Outputs`, and the layout under "Launch review process → output format". Claude is directed to these places by Step 5, "Assemble the review", of launch-review, a skill of the product-legal plugin in Anthropic's claude-for-legal repository.